**The ShipBob connector for Claude authenticates with OAuth, correct?**

Yes. The ShipBob connector for Claude uses OAuth, an authorization method. ShipBob's marketplace listing puts it this way: "Uses OAuth, so your data stays secure and scoped to your account." The security and scoping statement is ShipBob's own claim about the connector it builds and maintains. As ShipBob describes it, the scope is the merchant's own ShipBob account, so the orders, inventory, products and shipments Claude reaches through the connector belong to that account, across all of its channels and fulfillment centers.